`CLAUDE_CODE_DISABLE_NONESSENTIAL_TRAFFIC`, the Claude Code environment variable that turns off auto-updates, telemetry, and similar traffic, leaves two things alone. It doesn't cover the auto-install of the official plugin marketplace, which `CLAUDE_CODE_DISABLE_OFFICIAL_MARKETPLACE_AUTOINSTALL` disables. It also doesn't affect gateway model discovery, which has its own opt-in. To disable both the traffic and the auto-install, set both variables:

```bash
export CLAUDE_CODE_DISABLE_NONESSENTIAL_TRAFFIC=1
export CLAUDE_CODE_DISABLE_OFFICIAL_MARKETPLACE_AUTOINSTALL=1
claude
```